# Troubleshooting: Claude Code 1.0.51 to 1.0.68 on Windows

These entries explain behavior in Claude Code's Windows releases of July and August 2025. Check the installed version before reading them:

```
claude --version
```

**Claude Code does not run natively on Windows.** Native Windows support was added in version 1.0.51 (July 11, 2025), and it required Git for Windows. Confirm that the version is at least 1.0.51 and that Git for Windows is installed.

**Shift+tab does not switch modes.** Version 1.0.54 (July 19, 2025) set the Windows mode-switching shortcut to alt + m. Version 1.0.56 (July 23, 2025) enabled shift+tab for mode switching on Windows, but only on versions of Node.js that support terminal VT mode. Both the Claude Code version and the Node.js version matter for that key.

**Project history seems to be missing after an upgrade.** Version 1.0.68 (August 4, 2025) improved the Windows permission checks for allow / deny tools and for project trust. A possible side effect was a new project entry in `.claude.json`. Users who wanted to keep their history had to merge the history field manually.

**A settings file may be invalid.** The `/doctor` command began helping users identify and fix invalid settings files in version 1.0.51, the release that brought native Windows support.

**The problem may involve CLAUDE.md or an MCP tool.** Version 1.0.68 enhanced `/doctor` with context about CLAUDE.md and about MCP (Model Context Protocol) tools for self-serve debugging. Releases before August 4, 2025 lacked that enhancement.